A regulator copied on or mentioned in a Data Subject Access Request (DSAR) is reason enough to escalate it. So is a requester who is, or might be, a plaintiff, opposing counsel or journalist, or who disputes an earlier DSAR response. An unusual scope, such as "all data including internal communications about me," and a litigation hold on the individual's data complete the list. Claude is told to escalate in these cases, following the escalation table in the plugin's CLAUDE.md, by the dsar-response skill in Anthropic's claude-for-legal privacy-legal plugin.